Sometimes critical-path removals, meaning `rm` or `rmdir` on targets such as the working directory itself, keep their normal prompt or denial from the start of a Claude Code session to its end, even though `CLAUDE_CODE_EVEN_MORE_DANGEROUSLY_SKIP_PERMISSIONS` is set to drop that prompt in `bypassPermissions` mode. Claude Code reports this case at startup with one of two wordings: `has no effect on dangerous rm commands in this session` or `has no effect in this session`. The variable requires v2.1.311 or later and is for isolated, expendable environments only.